**Why isn't the response just text when Claude runs code?**

My parser grabs the first block of the response and expects that to be the whole answer. Since I enabled the code execution tool on the Anthropic API, I'm seeing other things. What should I expect?

When Claude uses the code execution tool, the response contains several types of blocks:

- Text blocks hold Claude's analysis and explanations.
- Server tool use blocks hold the actual code Claude decided to run.
- Code execution tool result blocks hold the output from running that code.

A churn analysis might open with a text block, follow with a server tool use block whose code imports pandas, and then show a tool result. Your parser should go through all the blocks by type.